**How to Set Up Apps, an Agent and Alerts with the Ando Plugin**

The Ando plugin for Claude bundles an Ando connector, which connects to mcp.ando.so, with six skills. Three of them handle setup: ando-connect-apps, ando-connect-first-agent and ando-alert-channel. The remaining three are ando-build-mini-app, ando-catch-up and ando-coordinate-work. One workable order for the setup skills follows.

1. **Connect the team's apps.** Use ando-connect-apps for first app setup. It connects the apps that an Ando team uses and covers two choices: account ownership and agent access. It then verifies permissions with a real read. Return to this skill whenever a required account has to be added.

2. **Connect an agent.** Use ando-connect-first-agent for agent onboarding or for getting a first working connection. The skill connects a first Ando agent and chooses which conversations and apps that agent can access. Its check is a real exchange.

3. **Route events into a channel.** Use ando-alert-channel to set up alerts and event feeds from connected apps in an Ando channel. An event feed carries external events into the channel. The same skill refines a feed later, so it also applies when filters and delivery need adjusting or when an existing feed needs troubleshooting.

The first two steps each include their own kind of verification. For apps it is a real read that confirms permissions, and for the agent it is a real exchange.